**Given a connection on my Claude OAuth app's Overview tab, how do I work out whose it is?**

Cross-reference it with the **User events** tab in the Claude Console. **Linked customers** on **Overview** lists active connections of every type. A sign-in connection, from signing in with Claude (a Beta Service), has the type `individual`, and its row names no user.

**User events** shows each sign-in with its **Connection ID**, when there is one. If the sign-in included the `openid` scope, **Identity** shows the `sub` from the user's ID token claims. Find the event with the matching ID and read the `sub`.

Two limits apply: the tab covers only the last 28 days of sign-ins, and the `sub` depends on `openid`. Viewing these tabs requires the Admin role.